Whether a user's daily project activity lands in `chat_metrics` or in `chat_cowork_unified_metrics.chat` depends on one test: did they send a chat message that day in Chat and Cowork unified, which brings Cowork's features into claude.ai chat? If so, everything goes to the second location; if not, to the first, and never to both. This rule applies when Claude Enterprise Analytics API user activity is filtered by project. That filter rejects `chan_` IDs, used by the new projects experience, with a 400 error, because it takes only classic project IDs.